After swapping one login for another, a developer at a laundry-pickup service finds that Terraform halts on the Claude API. The workspace named in the configuration hasn't changed, but the new credential belongs to a different one.

In the beta Anthropic Terraform provider, `workspace_id` is optional on the Claude API and doesn't select the workspace. The credential selects it, and the provider stops when the two differ. The developer can use a credential for the intended workspace, or correct or remove `workspace_id` if the credential's workspace is the right one.

One case works the other way. From provider version 0.2.0, an API key that isn't scoped to a workspace acts in the workspace that `workspace_id` names. That exception doesn't cover Admin API keys, keys that are scoped to a workspace, or provider versions before 0.2.0.